Rafael lost the credential for his team's OAuth app when a laptop was replaced. In an export from the Claude Compliance API activity feed he spots a field called `oauth_client_secret_id` and plans to paste its value into the app's configuration.

That will not work. The field is a tagged ID that identifies a client secret, and it is not the secret itself. It appears on two activity types returned by `GET /v1/compliance/activities`: `platform_oauth_app_client_secret_created` and `platform_oauth_app_client_secret_revoked`. Both also carry `oauth_app_id`, the tagged ID of the OAuth app that the secret belongs or belonged to.

These two fields are useful for bookkeeping. Rafael can group records by `oauth_app_id` to see one app's secrets, and pair a creation with a revocation through the same `oauth_client_secret_id`.